**How to Investigate Claude Spend by Team in Claude Enterprise**

These steps are for a Claude Enterprise admin who wants to learn which teams are driving usage and cost, and then act on the answer.

1. **Start with the analytics dashboard.** It shows usage and cost by group and by user. Next to each cost it displays the output involved, such as artifacts created, files edited, and skills and connectors used.

2. **Filter by SCIM group.** SCIM is a standard for syncing users and groups from an identity system. The dashboard can be filtered by your SCIM groups, so you can narrow the view to the group you are examining.

3. **Ask a question in plain language.** For example, ask which teams doubled their usage this month. Claude Enterprise analytics returns charts in response.

4. **Export the charts.** The charts that answer a plain-language question can be exported.

5. **Use the Analytics API for programmatic access.** The same usage and cost data is available through the Analytics API, which suits cases where your own code needs the figures.

6. **Script limits with the Admin API.** If the investigation shows that several groups need a spend limit set or changed, the Admin API lets you script spend limits across many groups.

The two APIs in steps 5 and 6 serve separate purposes: the Analytics API supplies the data, and the Admin API handles spend limits.